**Q: Is there a way to see how often my developers accept or turn down the file changes Claude Code proposes?**

The `claude_code_metrics.tool_actions` object in the response of `GET /v1/organizations/analytics/users` has this. It breaks the numbers out per file modification tool in Claude Code, under four keys: `edit_tool`, `multi_edit_tool`, `notebook_edit_tool` and `write_tool`.

All four share the `AnalyticsToolActionCounts` shape, with `accepted_count` for tool proposals accepted and `rejected_count` for tool proposals rejected. For example, a user's accepted proposals from the edit tool are at this path:

```
claude_code_metrics.tool_actions.edit_tool.accepted_count
```

You need a Claude Enterprise plan and an API key with the `read:analytics` scope to call the endpoint.